**Decision guide: which part of Product Tracking Skills fits the situation**

Product Tracking Skills, found in the Claude plugin marketplace, is an AI-powered workflow for instrumenting product analytics. It sets out to get SaaS products data-ready through a codebase scan, a tracking plan and generated code. Its skills form an ordered lifecycle, and the cases below show where common needs fall within it.

**Stakeholders need a reason to do the work.** Start at the first step, `/product-tracking-business-case`, which produces a stakeholder-ready justification.

**The product has not yet been mapped.** The second step, `/product-tracking-model-product`, scans the code and maps entities and value flows. The listing offers "model this product for tracking" as a prompt to try.

**The model exists and the plan and code do not.** Continue in lifecycle order: `/product-tracking-audit-current-tracking`, then `/product-tracking-design-tracking-plan`, then `/product-tracking-generate-implementation-guide`, and last `/product-tracking-implement-tracking`. Suggested prompts for this stretch include "audit our current analytics", "design a tracking plan for our app" and "generate Segment implementation code from our tracking plan".

**A feature has shipped or changed.** Use `/product-tracking-instrument-new-feature`, the skill intended for later in a product's life, to bring the tracking plan up to date. The listing also suggests asking "what tracking does this new feature need?"

**Coverage may be slipping as commits land.** This is the job of the background tracking watchdog agent. It watches commits and automatically flags telemetry coverage gaps so that analytics stay in sync with the product.